**What to check before uploading a custom skill to Claude**

Give the folder the same name as the skill, include the required `skill.md` file, keep invalid characters out of both the name and the description, and make sure the ZIP file stays within size limits. These four points apply to a custom skill, a workflow package that you upload to Claude as a zipped folder. Getting one of them wrong is a common cause of a skill upload error.